Tidying history seems harmless, so a car repair diagnostic chat strips an outdated symptom paragraph from a driver's earlier message before each new request. Then the Claude API starts answering with a 400 error.

That error comes from prefix checks on thinking blocks, which hold the model's earlier reasoning. On November 9, 2026, Anthropic ran Claude Opus 5.5 and Claude Fable 5.2 on the Messages API with adaptive thinking, `high` effort, no caching, and `prefix_mismatch_behavior` set to `"error"`. In a conversation that had no compaction (no summarizing of history), three edits each got the 400 error: adding a tool to `tools`, rewording the system prompt, and removing a text block from an earlier user turn. The test used one such conversation per model.

With that setting, the chat should leave earlier turns, tools, and the system prompt as sent, and put the correction in a new user turn.